**Q: I've got Blast Radius and Token Weather both on, in a smallish terminal window. Sometimes a command gets held and I see no buttons at all. What's going on?**

The two Claude Code mods are probably competing for the same space. Blast Radius draws its side pane only in a terminal about 144 columns wide or more. Narrower terminals get the report in the band above the prompt, which only one mod can use at a time.

If another mod that draws there, such as Token Weather or Replay Theater, takes the band, the Proceed and Cancel buttons may not show, and the held command is refused after 10 minutes. The Blast Radius README advises using a wider terminal, or turning the other mod off, when you rely on Blast Radius.